**Acting on lifecycle events in Claude Code**

An action may need to happen at a specific moment in a Claude Code session: when a tool executes, when a prompt is submitted, when a permission is requested, at compaction, or at a session boundary. These moments are among Claude Code's lifecycle events. Posting a Slack message when a session ends is one such action, and the feature that Claude Code triggers at these events is the hook.